Inference performance is one of the factors Anthropic names for selecting an embeddings provider, the outside service that turns text into numerical vectors for an application built with Claude. It covers two measurements: embedding lookup speed and end-to-end latency. The factor is a particularly important consideration for large-scale production deployments, so it deserves close attention when a system is headed for production at that scale.